A developer at a logistics company has built a Claude assistant that started with twelve tools and now needs to reach several thousand internal operations. She wants a worked example of letting Claude find the right tool itself instead of receiving the whole catalog each time.

The Claude Cookbook recipe "Tool search with embeddings", written by Henry Keetay and published on November 24, 2025, covers this case. It is a Python guide to scaling Claude applications to thousands of tools by using semantic embeddings for dynamic tool discovery, meaning that tools are found as a task calls for them. She would give Claude one `tool_search` tool and implement the search client-side. The recipe uses the `anthropic` Python SDK with the model `claude-sonnet-5-5`, and it loads `sentence-transformers/all-MiniLM-L6-v2` for the embeddings.